Hosting an MCP server on a home network, or giving it a name that works only over the company VPN, often leaves claude.ai reporting "Couldn't reach the MCP server." Claude accepts only globally routable addresses for a connector. A home network frequently sits behind NAT or carrier-grade NAT, and a VPN-only name has no routable address when looked up from the public internet. The usual setups behind these two cases are dynamic DNS providers and internal corporate DNS.